Priya maintains a small scheduling app connected to Zoom. One meeting notification broke her server, and she does not want to start a real meeting every time she tries a fix. She wants to run that exact message through her code again.

The testing and development guide in the Zoom plugin, a partner-built Claude plugin in Anthropic's knowledge-work-plugins GitHub repository, recommends building a simple webhook replay tool. A webhook is an event notification that Zoom posts to your server. The tool has two halves. First, each incoming payload is written to a file as it arrives. Later, the file is read back and passed to the same handler:

```javascript
async function replayWebhook(filename) {
  const payload = JSON.parse(fs.readFileSync(filename));
  await processWebhook(payload);
}
```

Because the payload sits on disk, Priya can test her fix against it repeatedly.